Two commands, `/usr/bin/curl` and `sh -c 'curl …'`, both run curl, yet neither is stopped in Claude Code by the rule `Bash(curl *)`. The reason is that matching works on the command in the form Claude wrote it, and these two begin with other text. This is how a `Bash` deny rule in `permissions.deny`, the list of tool uses Claude Code blocks, behaves.